`DefaultAzureCredential`, from the Azure Identity client library, can provide the Microsoft Entra token for Claude API Workload Identity Federation in a workload that already uses that library. Request the scope `api://<APP_ID>/.default`, where `<APP_ID>` is the audience app registration's client ID, and supply the token through the Anthropic SDK's identity token option (`identity_token_provider` in Python). This replaces direct calls to token endpoints. The library picks the right endpoint on every Azure platform, AKS with Entra Workload Identity included.